If the Slack defaults, the workspace and the channel all contain guidance text for Claude Tag, a read of what applies lists all three origins, with the Slack defaults first and the channel last. Reading the same channel's stored values can list nothing beyond the channel. With no text at any level, the result is an empty list. In the Claude Tag API (beta, open only to Claude Enterprise organizations), this broadest-first list is the source for the `instructions` setting, found in the object's `sources` field.